**Porting a browser driver from Python to TypeScript**

A driver is the class that operates a browser for Claude's browser use tool. The browser toolset class is in beta in Anthropic's Python and TypeScript SDKs, and both name the base class `BetaAbstractBrowserToolset20260801`. A port changes three things.

**Imports.** Python uses three modules and TypeScript uses two.

| Names | Python | TypeScript |
|---|---|---|
| `BetaAbstractBrowserToolset20260801`, `BetaBrowserNavigateResult`, `BetaScreenshotResult`, `BetaToolsetCallContext`, `BetaURLContext` | `anthropic.tools.browser` | `@anthropic-ai/sdk/helpers/beta/toolsets` |
| `ToolError` | `anthropic.tools` | `@anthropic-ai/sdk/helpers/beta/toolsets` |
| `BetaBrowserLeftClickInput`, `BetaBrowserNavigateInput`, `BetaBrowserScreenshotInput` | `anthropic.types.beta` | `@anthropic-ai/sdk/resources/beta` |

The Python driver also imports `BetaBrowserState` from `anthropic.tools.browser` and `BetaBrowserStateTabEntryParam` from `anthropic.types.beta`. The TypeScript driver also imports the type `BetaBrowserToolsetOptions` from the toolsets helper path.

**State report.** Every driver must report its open tabs and what changed since the last report. Python defines a method, `_browser_state(self, context: BetaToolsetCallContext) -> BetaBrowserState`, which returns `BetaBrowserState(tabs=[...], state_changes=...)` with one `BetaBrowserStateTabEntryParam` per tab. Its `__init__` forwards toolset options with `super().__init__(**options)`. TypeScript moves the report into the constructor as an option, `super({ ...options, browserState: () => ({ tabs, state_changes }) })`. The tab fields stay `tab_id`, `title`, `url`, and `active` in both languages.

**Members.** A member is one browser action. Each one receives a `BetaToolsetCallContext` and a typed input. TypeScript declares members `protected override async` and keeps names such as `left_click` unchanged. Here `backend` is your own wrapper around a browser automation library:

```python
def left_click(
    self, context: BetaToolsetCallContext, input: BetaBrowserLeftClickInput
) -> None:
    self.backend.click(input.target, input.tab_id)
```

```typescript
protected override async left_click(
  ctx: BetaToolsetCallContext,
  input: BetaBrowserLeftClickInput
): Promise<void> {
  await this.backend.click(input.target, input.tab_id);
}
```